Tomás owns a small accounting practice on a Claude Team plan and wants everyone's work account off phones and tablets before Monday. The Mobile app restriction setting, on Team and Enterprise plans, can do this for a whole organization:

1. Go to Organization settings > Capabilities > Claude mobile apps.
2. Select an option under Mobile app restriction. Block all mobile apps fits his aim.
3. Confirm the change, which is required when adding a restriction or making it stricter.

A change can take up to 15 minutes to take effect, and some things that are already open, such as voice calls, can continue longer.

The restriction applies to every user in the organization, owners included, so Tomás's own phone will be blocked for the work account. He isn't locked out of the decision, because a blocked owner can change the setting from a computer.